**Self-test: Spend Limits API fundamentals**

**1. A company uses Claude Console and wants to cap each member's spend with the Spend Limits API. Can it?**
No. The API is limited to Claude Enterprise organizations, and Claude Platform (Claude Console) organizations have no access to it. An Enterprise organization uses it to set members' limits, trace where each limit is inherited from, and review or act on requests for more.

**2. Two Enterprise customers want to start, one usage-based and one seat-based. Which has setup to do for usage credits?**
The seat-based one. It turns on usage credits in claude.ai Organization settings, using a toggle labeled **Enable extra usage** or **Turn on usage credits**. The usage-based customer skips this step.

**3. The seat-based customer's admin can't turn the toggle on. Who can help?**
The primary owner, an organization owner or the Anthropic account team.

**4. A member has no per-user override. What limits their spend?**
Their effective spend limit, meaning the one resolved from the hierarchy of scope levels, is inherited. It comes from their group when the organization uses group-based limits, from their seat tier, or from the organization-wide default.

**5. Which endpoints deal with members' requests for a higher limit?**
The four endpoints of the spend limit increase requests resource. Two read requests, with the context needed to decide, and two resolve them:

```
GET  /v1/organizations/spend_limit_increase_requests
GET  /v1/organizations/spend_limit_increase_requests/{id}
POST /v1/organizations/spend_limit_increase_requests/{id}/approve
POST /v1/organizations/spend_limit_increase_requests/{id}/deny
```

**6. Is a denial sent with `DELETE`?**
No. Denying and approving are both `POST` calls on the individual request's ID.